**`display: "updates"` and `type: "between_tools"` side by side**

`display: "updates"` and `type: "between_tools"` are Claude API thinking settings that share one guarantee: each `thinking` block containing text is a progress update, a note Claude writes between tool calls.

| Setting | Model | Beta |
|---|---|---|
| `display: "updates"` | Models that support progress updates, such as Claude Opus 5.6 | `thinking-display-updates-2026-08-18` required |
| `type: "between_tools"` | Claude Sonnet 5.5 | None |

Under `"between_tools"`, the response also has no reasoning blocks at all.